Anthropic keeps no stored copy of an MCP tunnel's connection token for the Admin API to hand out. Each request for the token triggers a live fetch of the value. This is how Reveal Tunnel Token (`POST /v1/organizations/tunnels/{tunnel_id}/reveal_token`) works. It is a deprecated Claude Admin API endpoint that faces removal once its migration window ends, with `/v1/tunnels` on the Claude API as its successor.